**Briefing: silent connector failure in Claude for Manufacturing**

*The position.* The custom-connector skill in Anthropic's Claude for Manufacturing plugin, which covers linking a plant's systems to the plugin's skills, ranks a silently failing connector below having no connector at all. A missing connector leaves a gap that anyone can see. One that has failed without notice yields confident, wrong output that cannot be told apart from a healthy connection.

*Where it happens.* The skill assigns connectors to numbered tiers, and two entries in its failure table involve no error at all. Tier 4 connectors suffer schema drift, in which a vendor upgrade changes the table underneath and the view then returns either the wrong thing or nothing. Tier 7 connectors fail when an export stops landing and nothing anywhere reports it. That second case is the stated reason the plugin's `data-consolidate` skill includes a freshness check.

*What is recorded at registration.* Among the things Claude is told to record for a working connector is how it refreshes: in real time, by polling at an interval, or on an export cadence. The record also says what that pattern means for anything time-sensitive that reads the data. Alongside it goes what the connector cannot do, which the skill considers as important as what it can, because downstream skills need to know what to request elsewhere.

*What is said at handover.* Before handing the connector over, Claude is to state the specific failure mode for the tier that was built and to name who fixes it. The skill's reasoning is that nobody responds to an ownerless failure mode until a downstream skill reports something wrong and somebody follows the trail back.